**Spending in a Claude Managed Agents session: budgets and advisors**

On August 7, 2026, Anthropic announced spend limits for sessions in Claude Managed Agents. The feature is for API accounts, and it lets a developer leave a session running without facing an open-ended bill.

The limit takes the form of a budget. A budget is a hard cap on what a session may spend, and the spend is measured at list rates. Its amount is written in cents, so a value of "500" means $5. When a session reaches its budget, it does not start new model requests. It pauses, and the stop reason that it reports is `budget_reached`. A developer who sees that stop reason knows that the session paused because it arrived at its cap.

The same announcement described a second feature with its own billing rule, the advisor. An advisor is a model that the session's primary thread consults in the middle of a turn. Anthropic gives planning and a final review as examples of the moments when such a consultation happens. One condition governs the choice of model: the advisor must be at least as capable as the model that the agent itself uses. Each consultation bills at the advisor's rates.

The two features answer different cost questions. The budget sets the most that a session may spend at list rates and determines what the session does on reaching that amount. The advisor's billing rule determines which model's rates apply when the primary thread asks for a consultation.